A consultant is building an inventory spreadsheet of a client's Claude Managed Agents deployments. For each one she needs columns for the job it is given, how many tries it gets and how its work is judged. The `anthropic_beta_deployments` data source of the Anthropic Terraform provider keeps all three in one place: the `user_define_outcome` event inside `items.initial_events`, the list of events sent to each session immediately after creation.

That event has three read-only attributes. `description` is a String that says what the agent should produce. `max_iterations` is a Number that counts the eval→revision cycles before giving up. `rubric` is of type Attributes, a nested object rather than a plain value, and it says how to grade the outcome. Her first two columns can take the values directly, while the third requires reading inside `rubric`.